**The `open` attribute of `doc-plan` in html-plan**

`open` is an attribute of `doc-plan`, an element of the html-plan plugin, whose plans are trees of claims. It sets how far the tree starts open and accepts `open="0…3"` or `open="needs"`. With `needs`, only the paths to decisions are opened. The default is `0`, which keeps every claim closed, so the page begins as the list of level-1 claims. The html-plan blocks reference says to leave the attribute at that default.

```html
<doc-plan open="needs">…</doc-plan>
```